While reading logs from a warehouse inventory agent, an engineer sees something that looks like a bug. The agent runs Claude Opus 5.6 through the Messages API with `output_config.effort` at `high`, yet several responses contain no thinking blocks, the blocks in which Claude reasons before answering. All of them follow a stock-lookup tool returning its data. This is expected behavior. In a tool-use loop, a follow-up request that does nothing but process tool results may skip thinking at any effort level, high levels included. Effort sets how much work Claude puts into a response, and raising it makes Claude think more readily and for longer, but it doesn't force thinking on every step. The engineer's code should accept responses without a thinking block, and the missing blocks are no sign that the effort setting was ignored.